`403` from the Tunnels API, arriving after a successful OIDC JWT exchange, has two possible meanings during setup of an MCP tunnel on Claude Platform (research preview). Either the federation rule's scope doesn't include `workspace:manage_tunnels`, or the rule's service account isn't a member of the tunnel's workspace. Set the scope on the rule and add the service account to the workspace.